A developer at a fitness-coaching app planned a workaround: ingest each Access Transparency event from the Activity Feed, then poll again in case its log position gets filled in afterward.

That second pass is not needed once the organization's transparency log exists and while it stays enrolled. The log is a beta, append-only record for eligible Access Transparency customers. Under those conditions each event is appended to it first, and only then served by `GET /v1/compliance/activities` with its position in `transparency_log_leaf_index`.

Should a fault stop the feed from obtaining that index, the feed holds the event back instead of serving it without one. Nothing is lost, because the log already contains the event. It shows up on the feed, index included, after the fault is remediated, so his ingestion should allow for late arrivals.